# Troubleshooting: Claude Code's waiting banner flickers behind a gateway

**Symptom.** You reach the API through a gateway, and `Waiting for API response · will retry in … · check your network` appears and vanishes while Claude thinks.

**Fix.** Update Claude Code to v2.1.309 or later. From that version, gateway connections get 45 seconds without data before the banner shows, where earlier versions allowed 20 seconds. The longer threshold covers three setups:

- `ANTHROPIC_BASE_URL` pointing to a host other than the Anthropic API, for example an LLM gateway
- a Claude apps gateway session
- Claude Platform on AWS with `ANTHROPIC_AWS_BASE_URL` set

**Telling harmless from serious.** The banner removes itself as soon as data resumes or a retry goes through. When it shows up again on each attempt, handle it as a network problem.

**If the network or proxy is slow.** Two environment variables govern how long a request may wait at its start.

`API_TIMEOUT_MS` gives each request attempt a window, in milliseconds, to receive its response headers. The default is 600000, which is ten minutes, and slow networks or proxies are the reason to raise it. Once the headers are in, it places no limit on how long the streaming response continues.

`CLAUDE_STREAM_FIRST_BYTE_TIMEOUT_MS` is the deadline, in milliseconds, for the first response byte of a streaming request. It needs v2.1.242 or later. By default it is unset and Claude Code picks the deadline itself. `API_TIMEOUT_MS` also caps this first-byte deadline.

```bash
export API_TIMEOUT_MS=900000
export CLAUDE_STREAM_FIRST_BYTE_TIMEOUT_MS=120000
```

These example values allow fifteen minutes for headers and two minutes for the first streamed byte.